**Q: I pushed fixes to my pull request and entered `/code-review ultra check PR 123 again`. Claude Code wouldn't start the review. I thought it accepted plain language?**

It does, but not when the words include a PR reference. If the text after `/code-review ultra` mixes a PR reference with other words, Claude Code doesn't launch ultrareview, its research preview cloud code review. It asks you to rerun the command in one of two ways.

To review that pull request, which must be on `github.com`, pass the number alone:

```text
/code-review ultra 123
```

To review your current branch, leave the PR reference out. Text of more than one word that has no such reference and isn't a branch name is kept as a note.